Under 9 seconds is WeInc's stated time between a user approving a website and that site being live at its own weinc.app address. Approval has to come first: the user sees a private preview immediately in the Claude chat, and the site stays unpublished until they agree. Claude then reports the time that publishing took. This preview-then-publish sequence belongs to the Claude marketplace plugin Instant Website by WeInc.